Given access to every table in the analytics warehouse, a business intelligence developer is told to build one screen for the product team and does not know where to begin. The metrics-review skill in Anthropic's product-management plugin says a good product dashboard answers "How is the product doing?" at a glance, and that the work should start with the question, not the data. The developer first asks which decisions the dashboard supports and designs backwards from them.

Layout then follows a hierarchy of information, in which the most important metric is the most visually prominent. The North Star metric sits at the top. L1 metrics, the health indicators such as activation and retention, come next. L2 metrics, the diagnostic detail used to investigate changes in L1 metrics, are available on drill-down.